`Cause:` is the label that can end the Claude Code notice, the warning a local Claude Desktop Code session shows (version 18.19841.1 and later, on macOS or Linux) when the shell-command sandbox is on but doesn't start. If the notice ends with `Cause:`, the administrator fixes that cause on the device, for example by preparing the missing Linux packages `bubblewrap` and `socat`. If the label is absent, the user starts a new session, and should the notice return, sends the administrator the error from the failed command shown above the notice.